**A symlink to a denied file is denied in Claude Code**

Placing a link inside an approved folder doesn't give Claude access to a denied file. With `Read(./project/**)` allowed and `Read(~/.ssh/**)` denied, a symlink at `./project/key` that points to `~/.ssh/id_rsa` is blocked. Even a link whose outside target isn't denied falls outside the allow rule, because the target lies beyond the allowed directory. The principle behind both cases is Claude Code's symlink matching: allow rules need both the requested path and the resolved file to match, and deny rules need only one of them.